To tell what format a Compliance API file download really has, look at its bytes. Declared labels can mislead: when claude.ai keeps a Claude Enterprise chat document as extracted text, the name, `mime_type`, and `Content-Type` header may go on reporting the original format. For the same reason, a size or checksum might not match the user's own copy, because the `size_bytes` and `md5` fields refer to the stored content.